**I assumed the Presentations & Slides Design - Automations.app plugin was only about making slides look nice, like fonts and layouts. Is that right?**

No, its scope is wider than appearance. The Claude marketplace listing for Presentations & Slides Design - Automations.app does name visual topics: slide layouts, typography, visual systems, charts and accessible design. It also names work on content and message, including story structure, marketing strategy, research and speaking notes, along with investor and sales decks as deck types. Two further areas, redesign and export QA, round out the list. The listing gives these areas as the coverage of the plugin's 23 skills.